When no email address exists for a supplier, the draft shows `[recipient: not on file]` in its place; making one up is never allowed. A draft counts as ready only when no hold condition applies to it, and readiness signals that the buyer can now send it, with no claim that it has gone anywhere. The label for that state is `SENDABLE`, as defined for supplier emails by the `supplier-quote-request` skill in the Claude for Manufacturing plugin.